**Worked example: customer concentration from QuickBooks**

Suppose an owner asks Claude, working with the report-builder skill from Anthropic's small-business plugin, what share of revenue the three largest customers provide. The business has QuickBooks and HubSpot connected. All figures below are hypothetical.

The first choice is where revenue comes from. The skill warns that CRM deal values are forecasts, so when a report mixes CRM and accounting data, revenue always comes from the books, and the report says which system each number came from. Within QuickBooks, revenue, expenses and net income are taken from the Profit and Loss report's rows or from `monthlyBreakdown`. The summary fields `totalExpenses`, `grossProfit` and `grossProfitMargin` are never used, since they report 0 or 100% against real rows. Assume revenue is USD 100,000.

Next comes the sales-by-customer summary. Customer A has jobs underneath it, and the skill notes that any customer with sub-customers or jobs gets two rows carrying the same figure. The report's own top-customer list contains both.

| Row | Amount |
|---|---|
| Customer A (parent summary) | USD 30,000 |
| Total for Customer A | USD 30,000 |
| Customer B | USD 20,000 |
| Customer C | USD 15,000 |

Read naively, Customer A ranks twice, the top three rows sum to USD 80,000, and concentration appears to be 80%.

The skill tells Claude to drop rows whose metadata type marks them as a total before ranking, summing or computing concentration, and to keep the parent summary row as the real one. With "Total for Customer A" removed, the top three are A, B and C at USD 65,000, or 65%. The skill states that concentration built on unfiltered rows "is wrong every time, not occasionally."